**`include_inherited=true` in the Claude Tag API**

`include_inherited=true` is a query parameter for reading a Slack channel in the Claude Tag API, a beta for Claude Enterprise organizations. A channel also gets settings from its workspace and from the **Slack** page in Claude Tag settings, and this parameter shows the result. In the response, `settings` holds the values that apply, and `sources` shows where each one comes from. `CHANNEL_ID` is the channel's `slch_` ID.

```bash
curl \
  "https://api.anthropic.com/v1/organizations/claude_tag/slack_channels/$CHANNEL_ID?include_inherited=true" \
  -H "x-api-key: $ANTHROPIC_API_KEY" \
  -H "anthropic-version: 2026-10-21" \
  -H "anthropic-beta: experimental-claude-tag-2026-10-21"
```